At a youth literacy nonprofit, Marcus handles payroll, scheduling and the office lease. Nobody there works in marketing, so the end-of-year donation drive is his too, squeezed into a few spare hours. The campaign guides he has found all assume a communications team, and he wonders whether any example matches his circumstances.

The closest match is the Claude Academy nonprofit marketing tutorial "Plan a year-end campaign with Claude." The person using Claude Cowork in it is an operations lead at an organization that has no marketing staff, and she has to plan a year-end campaign on five hours a week. Since her role and her time limit resemble his, Marcus can use the tutorial as a model: it shows Claude Cowork producing a plan, an appeal draft and a board deck for someone who is not a marketer.